**How much freedom a host has when adding MCP-served skills**

A host application that already loads Agent Skills from disk can choose its own tool shapes, names and routing when it adds skills delivered by Model Context Protocol (MCP) servers. What it should aim for is one shared loading and reading path for both kinds of skill, with each MCP skill still marked by where it came from. This advice comes from the Implementation Guidelines of SEP-2640, the Skills Extension proposal created 2026-04-23 and now Final. They sit outside the normative specification, and their end-to-end host walkthrough shows one possible design, not a required one.